Cloud sessions in Claude Code became tolerant of setup script errors in version 2.1.314, released October 30, 2026. A session launched from the web, desktop or mobile app started even when a setup script exited with an error. Earlier, the same error made the session fail to start. A running session is therefore not proof that its setup script succeeded.